Loading the app's authentication JWT once at startup and reusing it is the wrong pattern for a service that refreshes customer tokens in Linked billing, part of the Claude Platform OAuth beta. The service goes back to the file each time it sends a refresh. That JWT comes from your identity provider and is called the client assertion. In Python, the read uses the path held in an environment variable:

```python
Path(os.environ["CLIENT_ASSERTION_FILE"]).read_text().strip()
```

A second rule covers the same request, and it concerns a parameter to leave out: don't send `scope`.